**Reviewing a plan from Claude Code's Plan Mode**

Plan Mode in Claude Code produces a detailed plan without editing your source files, and you review that plan before accepting it. One check to make is whether the plan names the files you expected. If it does not, tell Claude what it missed and read the new plan. A good way to practice is to open a project you know well and ask for one small change you would make anyway.